"Install as app" is the last of three steps for building a Mac or Windows app with Claude. The user describes the app to Claude, tries it as an artifact, and then clicks "Install as app." There is no need to package or sign the app. It uses the person's Claude account, so no API key or separate login is involved.